# Worked example: an async service with its own token broker

A Python service runs on `asyncio` and gets its Google Cloud access tokens from an in-house broker. It needs to call `claude-haiku-5-5` through Google Cloud, and the team does not want the Anthropic Python SDK to talk to `google.auth` at all.

The matching client is `AsyncAnthropicGoogleCloud`, the async version of `AnthropicGoogleCloud`. It takes the same `project`, `location` and `workspace_id` arguments. The broker plugs in through `token_provider`, a callable that returns a GCP access token.

```python
import asyncio
from anthropic import AsyncAnthropicGoogleCloud

client = AsyncAnthropicGoogleCloud(
    project="your-gcp-project",
    location="us-central1",
    workspace_id="wrkspc_...",
    token_provider=lambda: my_token_broker.fetch(),
)

async def main():
    message = await client.messages.create(
        model="claude-haiku-5-5",
        max_tokens=1024,
        messages=[{"role": "user", "content": "Hello!"}],
    )
    for block in message.content:
        if block.type == "text":
            print(block.text)

asyncio.run(main())
```

Here `my_token_broker` is the team's own object. The client invokes the provider on every request, so refreshing an expiring token can happen inside the broker code. Should `fetch()` be synchronous, the async client runs the provider off the event loop. An async provider, or one that returns an awaitable, is accepted as well.

The explicit `project` matters in this setup. The client derives its URL and therefore needs a project. It can often find one by itself, either from a `credentials=` object that exposes one or from whatever Application Default Credentials resolve to (a service-account keyfile, `GOOGLE_CLOUD_PROJECT`, or instance metadata). A `token_provider` offers no project, and without `project=` or `ANTHROPIC_GOOGLE_CLOUD_PROJECT` the first request raises an error asking for `project`.